Not every OAuth value sits at the same depth in a Claude Managed Agents (beta) vault credential of type `mcp_oauth`, which authenticates to an MCP (Model Context Protocol) server. The current token and its expiry go at the top of `auth`, as `access_token` and `expires_at`. The refresh token, token endpoint, client ID and scopes (one string separated by spaces, like `'channels:read chat:write'`) are nested in PHP under the key `refresh`.

```php
$auth = [
    'type' => 'mcp_oauth',
    'mcp_server_url' => 'https://mcp.slack.com/mcp',
    'access_token' => 'xoxp-...',           // top level
    'expires_at' => '2026-04-15T00:00:00Z', // top level
];
$auth['refresh'] = [
    'refresh_token' => 'xoxe-1-...',
    'token_endpoint' => 'https://slack.com/api/oauth.v2.access',
    'client_id' => '1234567890.0987654321',
    'scope' => 'channels:read chat:write',
    'token_endpoint_auth' => ['type' => 'client_secret_post', 'client_secret' => 'abc123...'],
];
```